**I know my full tool set up front but want to switch tools on and off as the session goes. Editing `tools` per request gets me 400s on Claude Opus 5.6.**

Editing `tools` can invalidate earlier thinking on models with preserved thinking, and the request then fails the prefix check. Declare every tool on the first request, and set `defer_loading: true` on the ones you'll offer later. A deferred tool stays out of Claude's context until something refers to it.

To toggle a tool, append a system message that names it in a `tool_addition` or `tool_removal` block. This is beta on the Claude API and works with either header: `inline-tools-2026-09-15` or `mid-conversation-tool-changes-2026-07-01`. Platform support differs by header. Keep at least one tool non-deferred.